The `restock` skill in Anthropic's Small Business plugin carries over a rule from the `inventory-planner` skill: zero-velocity items, meaning those with no sales, are never reorder candidates. They appear on the slow-mover list along with the cash tied up in them. The skill's reasoning is that "No sales means stop buying, not buy more." Flagging this idle money lets dead stock get cleared instead of reordered.